**Where the expected `state` comes from**

`state` ties a Sign in with Claude (beta) callback to the browser that started the sign-in. The back end creates this random value when the user clicks the sign-in button and stores it with that browser's session. In this Python check, `stored` holds the values read from the browser's own session and `params` holds the callback's query parameters:

```python
import secrets

if not secrets.compare_digest(
    params.get("state", "").encode(), stored["state"].encode()
):
    raise ValueError("state does not match")  # redirect to your error page
```

Never find `stored` by searching for the callback's `state`. With that lookup, a forwarded link can sign the user in as someone else.